Farmers using a crop-price tracker want Claude to read charts on commodity websites. The developer passes every browser result through Python's `str()`, so captured screens reach Claude as long strings of base64 characters instead of pictures.

In the browser use tool (`browser_toolset_20260801`), a `tool_result`'s `content` may be a string or a list of content blocks. Text suits members like `navigate`, `read_page`, `left_click` and `type`. The `screenshot` member answers with an image block, so its handler returns a list that is used as is. Here `png_base64` holds the captured viewport:

```python
content = [{
    "type": "image",
    "source": {"type": "base64", "media_type": "image/png", "data": png_base64},
}]
```

Navigation and tab-management results need one more piece in a real executor, the code that drives the browser: a `browser_state` block. After `navigate`, for example, it reports the loaded tab's `tab_id`, `title`, `url` and `active` flag.